**HTTP headers are bytes on the wire anyway, so passing a `bytes` value in `extra_headers` should be harmless with the `anthropic` Python SDK, shouldn't it? One of our helpers returns `b"..."` and we hand it straight over.**

That stops working on 1.x. A header value of type `bytes` raises an error there, which is a breaking change from 0.x. Convert the value to a string with `.decode()` before it reaches the SDK:

```python
# Raises on 1.x when build_tag is bytes
headers = {"X-Build-Tag": build_tag}

# Works on 1.x
headers = {"X-Build-Tag": build_tag.decode()}
```

While upgrading, look at every place your code supplies header values, including `default_headers`, `extra_headers` and `with_options(default_headers=...)`, and decode any that arrive as `bytes`.